**Q: Two kinds of keys keep coming up for the Claude Compliance API. Which ones are they, and does it matter for reading activity events?**

Once the Compliance API is enabled for your organization, you create either a Compliance Access Key, which carries scoped permissions, or an Admin API key. For activity events, either one works: both types can retrieve, filter, and paginate the shared Activity Feed (`GET /v1/compliance/activities`), provided the key has the `read:compliance_activities` scope. Pass it in the `x-api-key` header to `https://api.anthropic.com`.

The choice matters beyond the feed, since chat content and session transcripts need a Compliance Access Key. Organizations on Claude Platform on AWS or Claude Models on Google Cloud (Anthropic managed) are an exception: they don't create these keys and read the feed with their platform's credentials and base URL.